For work on ocean containers in Claude, seven tools carry the word "container" in their names: `search_container`, `track_container`, `list_containers`, `summarize_containers`, `get_container`, `get_container_route` and `get_container_transport_events`. All seven belong to Terminal49, a plugin in the Claude marketplace for tracking ocean shipments and containers, and they account for more than half of its 13 tools.